In a warehouse inventory tool, a helper agent is waiting for a manager to approve a stock adjustment, but the manager has gone home. The developer wants to end the wait and wonders whether the model will respond in the process.

The tool uses a Claude Managed Agents (beta) multiagent session, and the helper's child thread is blocked on `requires_action`, meaning that it has tool calls pending on the client. Sending `user.interrupt` with that thread's `session_thread_id` closes every pending call with an error tool result:

```
"Tool execution was interrupted before completion. Please retry."
```

The thread then emits `session.thread_status_idle` again, this time with `stop_reason: end_turn`. That happens directly, and the model is not sampled, so the developer should expect no model reply. A thread belonging to a dynamic workflow run is the exception and follows the workflow interrupt rules.